`resume`, `resumeSessionAt` and `sessionId` are three string options of `query()` in the TypeScript Agent SDK (`@anthropic-ai/claude-agent-sdk`), and all three deal with session identity. `resume` takes the ID of a session to resume. `resumeSessionAt` takes a message UUID and resumes the session at that specific message. `sessionId` gives the session a UUID that you choose, replacing the one that would be generated automatically. The first two default to `undefined`, while `sessionId` is auto-generated when you omit it.

```typescript
import { query } from "@anthropic-ai/claude-agent-sdk";

for await (const message of query({
  prompt: "Continue the refactor",
  options: { resume: savedSessionId },
})) {
  console.log(message);
}
```